# Data ownership for risky tools: who writes, who reads (Python)

With async tools on the Claude Messages API, an application answers a slow call with a `"running"` result and delivers the outcome later. Risky steps in such an application rest on data that the application owns. A billing agent might assign ownership like this:

| Data | Written by | Never written from |
| --- | --- | --- |
| Refund approvals | The approver or the checking system itself | Claude's calls, or text that a tool passes on |
| Payees, addresses, URLs | The application's own records or lists | A raw value in Claude's call |

A sensitive value has two acceptable routes. The tool can take an ID that the code resolves, or the code can compare the supplied value with a list that the application keeps.

The `issue_refund` tool below takes the first route, and the refund's ID is its only input:

```python
def issue_refund(call, refund_id):
    approval = approvals.get(refund_id)   # filled by the approver
    if approval is None:
        return failed_result(call, "No approval on record for this refund.")
    payee = payees.for_refund(refund_id)  # looked up, not supplied by Claude
    return send_refund(call, refund_id, payee)
```

Here `approvals`, `payees`, `send_refund` and `failed_result` are application code, not SDK features. `failed_result` builds a `tool_result` block with `status: "failed"` and leaves out `is_error`, because a block can't carry both.

This design has a limit. Injected text in tool output can't bypass the `approvals` lookup, yet it can still sway which approved refund Claude issues, which listed value it picks, and at what moment.